In the law-student plugin of Anthropic's claude-for-legal repository, the `exam-forecast` skill's template has a "Question-style forecast" with three entries: the likely format, the fact-pattern density (how fact-heavy the hypotheticals are) and the call style (how the question is posed).

```markdown
- **Format likely:** [X issue-spotters + Y short answers + Z policy, or similar]
- **Fact-pattern density:** [fact-heavy / sparse / mixed]
- **Call style:** [one broad call / multiple specific calls / bullet sub-parts]
```